**Q: My understanding is that the report-builder skill gets bank balances from Zoho Books but not individual bank transactions. Have I got that right?**

Yes. The report-builder skill in Anthropic's Small Business plugin takes the cash position from `list_bank_accounts`, reading `current_balance` for each active account. There is no bank-transaction feed. Zoho Books gives balances only, along with an `uncategorized_transactions` count per account.

For dates and currency, the skill relies on the organisation record returned by `get_organization`. That record supplies `country_code`, `currency_code` and `fiscal_year_start_month`, so period references resolve against the business's year end.